The social-content-engine skill in Anthropic's small-business plugin covers the case where a Shopify product has no price available. It tells Claude to say that the price is missing and ask the owner. Falling back to the last price seen in an earlier session is ruled out, and the skill gives its reason directly: "prices change and the calendar is long-lived."